**Finding out who a Claude API key acts as**

An API key can act as a User, act as a Service Account, or be bound to neither. The first case is reported as `"user_actor"` together with the User's `user_id`, the second as `"service_account_actor"` together with a `service_account_id`, and the unbound case as `null`. All three outcomes appear in one place: the `principal` field of the Claude API's `APIKey` object.